Answering a long questionnaire on a phone is hard for a food truck operator who works with one eye on the grill. She asks what she will have to tell Claude about her business, and whether it all arrives in one block.

It arrives piece by piece. The happy-path pass criteria for smb-onboard, the onboarding skill in Anthropic's Small Business plugin, require the interview questions to be asked one at a time. The example transcript covers five topics:

1. A one-liner for what the business does.
2. How many people work there, including the owner.
3. The top three headaches right now.
4. The tools already used day-to-day.
5. How often to check in: daily, weekly or only when asked.

Short replies are enough in the example, where the made-up owner describes her business as "Hardware store. Retail and light contractor supply."